# Critical-path removals across Claude Code's permission modes

Claude Code treats certain deletions, such as `rm -rf ~`, as critical-path removals. What happens to one depends on the permission mode, the setting that controls which actions Claude takes without asking.

The classifier comes first. In `auto` mode a classifier model reviews actions in your place, and in certain `auto` sessions it can approve or block some critical-path `rm` commands whose target Claude Code cannot check ahead of time. `rm -rf "$DIR"/*` is an example. Every critical-path removal that the classifier does not decide falls to a per-mode default.

**`default` (Manual) and `acceptEdits`** ask you to approve the removal. **`dontAsk`** denies it.

**`plan`** normally asks as well. The exception arises when the classifier reviews commands during planning and no bypass permissions are available; Claude Code then follows the `auto` behavior.

**`auto`** asks in the terminal, with a time limit. Where that prompt is unavailable, the removal is denied. This covers an in-process teammate, a subagent started in the background, and anything outside the terminal: the VS Code extension's chat panel, the Desktop app, a `-p` run, or an Agent SDK session. The time limit and the denial outside the terminal apply in Claude Code v2.1.281 and later.

**`bypassPermissions`** still asks in the terminal, and a prompt from an in-process teammate or background subagent carries no countdown. The VS Code chat panel and the Desktop app deny the removal unless a `PermissionRequest` hook allows it.

These outcomes are defaults. In some modes an ask rule or a `PermissionRequest` hook changes them.